**Deprecated Claude model IDs on Agent Platform**

Four deprecated models remain listed for Claude Models on Google Cloud (Google managed), and each ID ends in `@` plus a date:

| Deprecated model | Agent Platform ID |
| --- | --- |
| Claude Opus 4.5 | `claude-opus-4-5@20251101` |
| Claude Opus 4.1 | `claude-opus-4-1@20250805` |
| Claude Opus 4 | `claude-opus-4@20250514` |
| Claude Sonnet 4 | `claude-sonnet-4@20250514` |

A dated ID does not always signal deprecation. Claude Haiku 4.5 uses `claude-haiku-4-5@20251001` and is not marked deprecated.